**Three failure modes in learning a company's risk calibration**

The `cold-start-interview` skill belongs to the product-legal plugin in Anthropic's claude-for-legal repository. It has Claude learn a company's risk calibration, meaning which issues block a launch at that company, which need work before shipping, and which are merely FYI. The skill names three ways this can go wrong and tells Claude to avoid each one.

The first is inventing a framework. A review framework is the set of categories that lawyers check on every launch, and some teams have none. When a team freestyles every review, Claude is to capture that fact as "reviews are ad hoc, no formal checklist." Structure can come afterward, because the plugin's launch-review skill can offer it later.

The second is treating "we've never blocked this" as though it meant "this is fine." A team's history may be silent on an issue only because the team has never run into it. Claude marks such an item with this flag:

```
[UNTESTED — this issue hasn't come up in the seed reviews, calibration is a guess]
```

The seed reviews named in the flag are the past launch review documents that Claude reads during setup.

The third is reading PRDs (product requirements documents) in place of review documents. The skill draws the distinction this way: "The PRD tells you what the feature does. The review doc tells you what the lawyer worried about." Claude is told to go after the second kind.